Seth Hain's second recommendation for enterprise leaders starting with AI concerned governance. The Epic SVP of R&D, speaking with Jonathan Dahlberg at Anthropic's "The Briefing: Enterprise Agents," said leaders should look closely at their governance processes and make sure they contain no unnecessary roadblocks. This followed his first point, that leaders must spend time with AI themselves. He summed up both with one line: "Start with leadership, and open the door to exploration."